**Our firewall team prefers allowing specific URL paths. Can we do that for Claude Code under the HIPAA configuration?**

No, allow each whole host instead of individual paths. The required hosts, such as `api.anthropic.com`, `claude.ai`, and `downloads.claude.ai`, must be let through both your proxy and your firewall over HTTPS on port 443.

Also be aware that browser sign-in can need more hosts than Anthropic's list for this setup names, so that list may not cover everything that sign-in requires. The HIPAA configuration is an organization setting on Claude Enterprise plans for organizations with a Business Associate Agreement (BAA), and Anthropic recommends completing network access before the configuration is applied.